A software founder has spent a year bolting small AI helpers onto her product, and she wants to read about a company that gave up on that approach and started over. One documented case is monday.com. A claude.com article by Aleksandra Todorova, dated August 20, 2026, reports that monday.com rebuilt its work management platform around Claude after its add-on AI features hit a ceiling. The result is an agent-first product built on a human-agent collaboration model, meaning people and AI agents work together and AI is woven into work at every level. According to the article, the new platform, with Claude at its core, handles the technical complexity so that customers can use frontier AI inside workflows they already know. In the same piece, monday's team shares five lessons from the transition.